**Why data can be retained despite a ZDR arrangement**

An organization with zero data retention on the Claude API, whether Legacy ZDR or the beta Enterprise Frontier Safeguards ZDR, may still send data that gets retained. The cause is using an ineligible feature, which the API might accept without an error. That data is governed by the feature's own documented retention policy, not by the arrangement, except where the Details column of the eligibility tables states a different rule. Ineligible features are the ones those tables mark "No".